**Q: Typing `--workspace-id` on every `ant` command is getting old. With an organization-scoped service account key for the Claude API, is the flag my only choice?**

A: There is a second route. Set the `ANTHROPIC_WORKSPACE_ID` environment variable, and the `ant` CLI reads it automatically. A personal or service account key scoped to the organization needs the workspace specified one way or the other, and the value must be a `wrkspc_...` ID in both cases.

```bash
export ANTHROPIC_WORKSPACE_ID=wrkspc_01...
```

The flag remains available when you want to state the workspace on the command itself:

```bash
ant messages create \
  --workspace-id wrkspc_01... \
  --model claude-opus-5-6 \
  --max-tokens 1024 \
  --message '{role: user, content: "Hello, Claude"}'
```